Some researcher groups in a Claude Security plugin scan are never asked about memory-safety bugs. This happens when the workflow, judging from the language alone and before the researchers are briefed, takes a group's code to be entirely in managed languages. The report must say so plainly and give only that reason: it may not claim the lens is inapplicable to such code, nor attribute the choice to the researchers or the panel. Affected groups appear in `coverage.prunedBuckets` as the group name plus `:memory-and-unsafe`.